Organization users and organization developers on Claude Platform can't create workspaces, the units that separate projects, environments, or teams inside an organization. That ability belongs only to organization admins. Members with the user or developer role also can't get into an existing additional workspace on their own, since an admin has to add them to each one.